**Binder Gauntlet: analysis tools**

Binder Gauntlet, Anthropic's skill for designing and checking de novo miniprotein binders, lists a group of analysis tools among the software to install. The group is TM-align or US-align, DockQ, DSSP, freesasa or another solvent-accessibility library, Biopython, and an ipSAE script. The guide describes ipSAE as the interface predicted-aligned-error score of Dunbrack, 2025.